**The customer approved, but swapping the authorization code for tokens fails with `unauthorized_client` and something about a workspace. Is their account misconfigured?**

The problem is in your app's setup, and you fix it in the Claude Console. For linked billing in the Claude Platform OAuth beta, an `error_description` that names a workspace problem points to the app's default workspace. The app needs one, it can't be archived, and the operator service account must be a member of it. The built-in workspace named **Default** is an example of one you can choose.

A different description, `the client is not registered for this grant`, means that the app has no operator service account, so choose one. Then exchange the same code again, within its 5-minute life.